**Q: I elevated to my admin role through PIM like always, but pushing out Claude for PowerPoint from Integrated apps fails. Is the add-in broken?**

The cause is on Microsoft's side. In the Microsoft 365 Admin Center, the Integrated apps page does not recognize roles activated through Microsoft Entra Privileged Identity Management (PIM), so the deployment of Claude for PowerPoint fails. Microsoft lists this as a known issue under tracking ID 11126536. To work around it, run the deployment from an admin account where the required role is assigned as permanently active, not PIM-eligible. Individual users aren't blocked by this issue: they can still install the add-in themselves from the "Claude for Microsoft 365" listing on Microsoft AppSource.